**Can members in Claude for Government bring their own plugins, and would I see those in the admin portal?**

They can only if an administrator allows it. Two settings govern this: **Let members add plugin marketplaces** and **Let members add their own plugins**. Each one is off by default.

If you turn them on, expect member-added plugins to stay separate from the ones you deliver as an administrator. They are not listed on the **Plugins** card under **Settings > Config**, so that card won't tell you what members have added themselves.